**Flashcards: batch and cache pricing for Claude Sonnet 5.5**

Prices are per million tokens. The base rates for Claude Sonnet 5.5 are $2 for input and $10 for output.

**Front:** What discount does the Message Batches API give?
**Back:** It takes 50% off both input and output.

**Front:** What else can batching change for Claude Sonnet 5.5?
**Back:** The output limit can rise from the synchronous 128K tokens to 300K tokens. This is a beta feature that requires the `output-300k-2026-03-24` beta header.

**Front:** Which models support that header on the Message Batches API?
**Back:** Nine do. The Sonnet models are Claude Sonnet 5.5, 5, and 4.6. The Opus models are Claude Opus 5.5, 5, 4.8, 4.7, and 4.6. Claude Haiku 5.5 completes the list.

**Front:** Is writing to the prompt cache cheaper than ordinary input on Claude Sonnet 5.5?
**Back:** No. A 5-minute cache write costs $2.50 and a 1-hour cache write costs $4, both above the $2 base price.

**Front:** What does a cache read cost on Claude Sonnet 5.5?
**Back:** It costs $0.10, which is 5% of the base input price.

**Front:** Does every Claude model use that percentage?
**Back:** No. Claude Sonnet 5.6, Claude Opus 5.5, and Claude Opus 5.6 share the 5% rate. Claude Fable 5.1, Claude Fable 5.2, Claude Mythos 5.1, and Claude Mythos 5.2 charge 2.5%. Other models charge 10%.

**Front:** Can a 300-token prompt be cached on Claude Sonnet 5.5?
**Back:** No. The minimum cacheable prompt length on this model is 512 tokens.